No error appears when a router sends a conversation back from the newer Haiku model to the older one, yet some content goes missing. The Claude API removes the thinking blocks (reasoning content) that Claude Haiku 5.5 generated from any request addressed to Claude Haiku 4.5. The removal happens because Claude Haiku 4.5 can't read them. The opposite direction behaves differently: moving from Claude Haiku 4.5 to Claude Haiku 5.5 keeps the conversation's reasoning.